Two options exist once your forward proxy intercepts TLS on a Claude Enterprise MCP tunnel stack's traffic: leave the tunnel client exempt, or inspect every connection. Each option has its own settings, and some settings are shared. Among the shared ones, the proxy's logs must not record the `Authorization` header, and requests from the setup component to `api.anthropic.com` must arrive with one header unmodified, namely `anthropic-beta`.